**We keep adding internal MCP servers to one Claude Enterprise tunnel. If we pass some cap, I assume the extras just get ignored?**

That assumption is wrong, and the real outcome is an outage. The cap is 100 routes, where a route is one name mapped to an internal server address. Once there are more than 100, the tunnel client is unable to connect, and none of its routes work. The servers that worked before go down along with the new one.

Count your routes before adding another. Include any route that points to an OAuth authorization server, since those are routes too. Going from 99 to 100 stays within the limit, while a 101st route stops the tunnel client from connecting.